An organization administrator who wants to see which workspaces a particular workload identity federation rule has been explicitly enabled in can ask the Claude API directly. The call is `GET /v1/organizations/federation_rules/{federation_rule_id}/workspaces`, with the rule's ID substituted for `{federation_rule_id}`. Anthropic names this beta endpoint List Federation Rule Workspaces. It needs an `org:admin`-scoped OAuth access token and does not work with an Admin API key.